**So the On-Call Kit's registry canvas lists our routines, and something checks weekly that the list hasn't gone stale. Have I got that right?**

Yes. In the On-Call Kit (anthropics/oncall-kit), the routine registry canvas is the at-a-glance view of which routines, meaning standing instructions to Claude, are set up in a channel. It gives the same answer you would get by asking "what routines are set up here?" in the channel. Routine 4 in `templates/routines.md` asks Claude to maintain it as a canvas or pinned note called "Standing work in this channel".

The check you have in mind is the drift check in the weekly handoff. It verifies that the registry still matches what is actually installed.